**Forty browser tabs and one big decision**

Leila is deciding whether her bakery should start selling wholesale to cafés. She has dozens of tabs open on pricing, packaging and delivery, and she has lost track of which claim came from where.

Research, an option in Claude's + menu, is built for a question of this size. It runs many searches and returns one cited brief, so Leila gets a single document with its sources instead of a pile of pages. Research is available on paid plans.

She chooses Research from the + menu and describes the decision, including her region and the kind of goods she sells. The trade-off is time: Research takes minutes. That is reasonable for a wholesale strategy, and it is the reason to save Research for big questions and skip it for a quick lookup such as a supplier's opening hours.